**Admin-only, plain-only or both: Zoom Team Chat scopes compared**

Zoom's granular OAuth scopes are permission strings tied to individual API endpoints. In the scope reference of the Zoom plugin for Claude (Anthropic's knowledge-work-plugins repository), Team Chat endpoints fall into three kinds according to whether the `:admin` suffix appears.

**Only `:admin` is listed.** All six chat migration endpoints belong here: `team_chat:read:migrated_channels:admin`, `team_chat:read:migrated_users:admin`, `team_chat:write:migrate_a_chat_channel:admin`, `team_chat:write:migrate_channel_members:admin`, `team_chat:write:migrate_chat_messages:admin` and `team_chat:write:migrate_chat_message_reactions:admin`. So does the management of administrators on account-level channels, with `team_chat:read:list_administrators:admin` for listing, `team_chat:write:administrator:admin` for promoting and `team_chat:delete:batch_administrators:admin` for batch demoting. The account-level endpoints for a channel's retention policy (`team_chat:read:retention:admin`, `team_chat:update:retention:admin`), activity logs (`team_chat:read:list_channel_activity_logs:admin`) and the account's public channels (`team_chat:read:list_channels:admin`) are of the same kind.

**No `:admin` form is listed.** Reminders have plain scopes only: `team_chat:read:list_reminders`, `team_chat:write:reminder` and `team_chat:delete:reminder`. The same is true of scheduled messages (`team_chat:read:list_scheduled_messages`, `team_chat:delete:scheduled_message`), pins (`team_chat:read:list_pinned_messages`, and `team_chat:update:pin_message` for operations on a channel message) and bookmarks (`team_chat:read:list_bookmarks`, `team_chat:update:bookmark`).

**Both forms are listed.** The chat session endpoints are an example. Listing a user's chat sessions takes `team_chat:read:list_user_sessions` or `team_chat:read:list_user_sessions:admin`. Starring or unstarring a channel or contact user takes `team_chat:update:chat_control` or `team_chat:update:chat_control:admin`.